**When the VS Code panel refuses to continue a session**

If Claude Code's VS Code panel declines to continue a session, check two conditions: whether the session is another account's, and whether telemetry or feature flags are turned off. That combination has led to a refusal since Claude Code 2.1.359, dated January 5, 2027. To keep going, continue in a copy of the session by running `/fork`.